Marisol builds a support tool on AWS and keeps troubleshooting notes as loose text files on a server. Her team already has a memory store for its Claude work on Amazon Bedrock, and she wants each note to live there as its own document.

The Claude API's beta Create a Memory endpoint on Amazon Bedrock adds a new memory, a text document at a path, inside a memory store. The method and route are `POST /anthropic/v1/memory_stores/{memory_store_id}/memories`. With the regional Bedrock host, the full URL is:

```
https://bedrock.$AWS_REGION.amazonaws.com/anthropic/v1/memory_stores/$MEMORY_STORE_ID/memories
```

Marisol substitutes her AWS region and her store's ID, which has the form `memstore_...`. She then sends one POST per note, with the note's text in `content` and its location, such as `/projects/foo/notes.md`, in `path`.